Borrowing a trust policy from Anthropic's published Enterprise Frontier Safeguards (EFS) setup files is a mistake, and so is deploying those files whole. The temptation is understandable, since the CloudFormation template and the Terraform file for a customer-held Amazon S3 bucket each start with deployment directions. In the documentation versions, though, a placeholder (`o-xxxxxxxxxx`) replaces Anthropic's AWS organization ID, whatever the header says. A setup built on these review copies ends in a failure at **Test setup**.